Priya runs operations at a furniture retailer. She knows which number she wants, the count of orders in each status over the past month, but she does not write database code. The Data Analyst plugin in Anthropic's GitHub repository anthropics/knowledge-work-plugins has a skill for this, named `write-query`. It writes a SQL query from a natural-language description, optimized for the user's SQL dialect (the variant of SQL that a given database uses) and following best practices. The invocation has the form `/write-query <description of what data you need>`, so Priya types her request after the command:

```
/write-query Count of orders by status for the last 30 days
```

The plugin is primarily designed for Cowork, Anthropic's agentic desktop application, and it also works in Claude Code.